**Changing Claude access from a script**

An operations lead at a logistics company has just been asked whether the team can stop updating Claude accounts one person at a time. She wants to know if a program can do that work, and whether her company qualifies.

It can, provided the company is a Claude Enterprise organization. On July 14, 2026, Anthropic announced in the Claude changelog that Claude Enterprise members can be managed with the Admin API. The feature was released in beta, and the beta is open to every Claude Enterprise organization.

The announcement covers listing and looking up members, changing roles, sending invites and managing groups by API. Her script would need the header `anthropic-beta: ce-user-management-2026-07-13` on requests for groups and custom roles, and no beta header on requests for members and invites.